**Q: A friend mentioned turning on "usage credits" in Claude. I figured that was an Enterprise-only thing. Which plans can actually enable them?**

They aren't limited to Enterprise. Usage credits can be enabled on Claude's Pro, Max, Ultra, Team and seat-based Enterprise plans. On those same plans, the usage settings page (**Settings > Usage**, at claude.ai/settings/usage) also shows how much of your plan's limit you've used. Setup guidance depends on your plan: the Claude Help Center has one article titled "Manage usage credits for paid Claude plans" and another titled "Manage usage credits for Team and seat-based Enterprise plans."